Every Monday a practice administrator compiles a summary from files that contain patient details, using a calendar reminder to start the job by hand. She wants Claude to run it on a timetable.

Scheduled tasks fit, provided they run locally. Her practice's Claude Enterprise organization has the HIPAA configuration applied, which brings local Claude Code and Cowork under its Business Associate Agreement (BAA) with Anthropic. Scheduled tasks in Cowork and in the Code tab of Claude Desktop run on the member's computer; they are available and covered under the BAA, so they may process protected health information (PHI). Scheduled tasks that run in the cloud are not available.

An Owner must first have turned on Cowork in Organization settings > Cowork, or, for the Code tab, Desktop in Organization settings > Claude Code.